`blockReadsOutsideWorkingDirectories` makes Claude's file tools in a Claude Desktop Code session refuse reads outside the working directories, whatever the permission mode. The working directories are the session's folder and any allowed roots from `allowedWorkspaceFolders`. In a local session, Claude also can't read a file that was attached or `@`-mentioned from outside those directories, so users should move it into the session's folder or an allowed folder beforehand. The key needs Claude Desktop 1.46388.1 or later and Claude Code v2.1.257 or later.